**Spending fewer tokens on a vulnerability scan**

To reduce what a codebase scan costs in Claude Code, narrow it to a smaller area of the repository, run it at the `low` depth level, or switch your session's model with `/model` before the scan begins. These steps help because repository size, scan depth, and model are what drive up token use, which can be large for this job. The scan in question is the Claude Security plugin's codebase scan, and its depth setting is named scan effort.